Not every one of the 118 routes mapped to IAM permissions for Claude Models on Google Cloud (Anthropic managed) is necessarily available to your organization, so check feature support first. The routes are spread across 74 permissions. To spot a read-only permission, look at the word after the dot and see whether it is `get` or `list`. This naming pattern, visible in `messages.create` and `models.list`, is the short form `resource.verb`.